Raw audio captured with the Zoom Video SDK for Linux is 16-bit PCM, sampled at 32 kHz, in mono, according to the Zoom plugin's Video SDK Linux guide. The guide plays the captured file with ffplay and converts raw audio to MP3 with ffmpeg, passing the same format, rate and channel options to each tool:

```bash
ffplay -f s16le -ar 32000 -ac 1 output/audio/mixed_audio.pcm
ffmpeg -f s16le -ar 32000 -ac 1 -i audio.pcm output.mp3
```